**`max_tokens` when thinking is enabled**

`max_tokens` is the output limit of a Claude Messages API request, and thinking tokens count toward it. A request that enables thinking should therefore set the value with headroom for the reasoning as well as the answer. The Claude Cookbook notebook on extended thinking with tool use, which runs Claude Sonnet 5.5 with adaptive thinking through the Anthropic Python SDK, uses 16000:

```python
MAX_TOKENS = 16000  # thinking tokens count toward max_tokens, so leave headroom
```